**Q: A teammate edited our federation rule's scopes yesterday, and now checking or unlinking customers fails. I thought scope trouble would show up as 403, but we see 401. Why?**

On these two Linked billing endpoints, a scope problem is a `401`. Both the status check (`GET /v1/user_profiles/{id}`) and the unlink endpoint (`POST /v1/user_profiles/{id}/unlink`) return `401` when the credential is missing, when it's invalid, or when its Workload Identity Federation rule doesn't grant `workspace:developer`.

These calls use an access token that your app's operator service account gets through Workload Identity Federation, and the token must come from a rule with `workspace:developer`, which is the default scope. See whether the edit removed it. If the rule still grants it, confirm that the request carries a valid token. Linked billing belongs to Claude Platform OAuth, a Beta Service whose behavior can change.